**When administrators and a pipeline both touch one plugin**

If administrators save versions of a Claude Enterprise plugin in claude.ai while your pipeline is supposed to decide what members get, have every run send the Plugins API request that sets the served version, including runs where it already matches. You cannot look up where the last version choice was made, and API choices from before November 8, 2026, should be regarded as claude.ai ones. The repeated request keeps the pin set through the API, so an administrator's save is stored and goes unserved until chosen, whatever the newest version was.